**Resolving "I hit an authentication error and couldn't finish this turn"**

This Claude Tag notice in a Slack thread is handled in three stages:

1. After a few minutes, the requester mentions Claude in the same thread, and the session picks up where it stopped.
2. If the message repeats on every retry, check the channel's GitHub repository access, then start a new thread.
3. If access checks out and the message still recurs, contact Anthropic support at https://support.claude.com with the channel and the time it happened.